**Q: Should my client keep a record of which tool definitions it has already put into the conversation, so that it never sends a duplicate?**

A duplicate does no harm as long as it is identical. With the `inline-tools-2026-09-15` beta header on the Claude Messages API, you define a tool by value by placing its full definition in a `tool_addition` block in a `role: "system"` message. Sending an identical definition again changes nothing, so a client can safely resend it, for example on a retry.

Watch for definitions that differ. A different definition under the same name replaces the earlier one from that position onward. If the name belongs to a different type of tool, the request returns a 400 error with `error.details.error_code` set to `tool_name_conflict`.